**Testing the Redis transcript store with or without a server**

The example Redis `SessionStore` adapter in the Claude Agent SDK for Python can be tested two ways. Without a server, `fakeredis` stands in for Redis inside the test process; that is `tests/test_example_redis_session_store.py`. With a real server, set `SESSION_STORE_REDIS_URL`, otherwise the live tests skip. They clean up after themselves: keys go under a random `test-{hex}` prefix, which teardown clears using `SCAN` and `DEL`. That live suite is `tests/test_example_redis_session_store_live.py`.

```bash
docker run -d -p 6379:6379 redis:7-alpine
SESSION_STORE_REDIS_URL=redis://localhost:6379/0 \
    pytest tests/test_example_redis_session_store_live.py -v
```